An on-demand compaction block, available under the Claude API's `compact-2026-09-04` beta, is the only thing behind which `thinking` blocks in retained turns still verify after client-side truncation or keep-tail compaction. Verification here is the preserved-thinking prefix check on the conversation before each block. A sliding window that uses the beta has to summarize old turns; merely dropping them is not enough. The break can also be avoided with server-side compaction, context editing, or simple compaction, which sends a summary and the new turn and replays nothing older.